A plugin a person installs in Claude Code cannot loosen a deny or an ask; the one exception is the plain prompt where no permission policy is set. Three kinds of rewrite count as not tightening: a more permissive decision, the same decision given under another reason, and the same decision with what it names changed. Any of them causes the dispatch to run again, skipping the user tier of person-installed plugins, and the engine's verdict from that run wins unless the chain's own answer was stricter. The sec-default mod enforces this at the `tool.check` event.